At an architecture firm with its own software group, a desktop support lead named Marcus looks after both Macs and Windows PCs. He has a finished Claude Code configuration and wants to push it out centrally as company policy, using the device management tools he already operates.

The anthropics/claude-code GitHub repository provides MDM deployment templates for this job. They are for distributing Claude Code settings as enterprise-managed policy through Jamf, Iru (Kandji), Intune or Group Policy.

The templates are in the `examples/mdm` folder. The README for the settings examples, which lives in `examples/settings`, points to the same place by its relative path, `../mdm`, under the heading "Deploying via MDM." Marcus can look there for a template for his tool. That README also recommends testing configuration files locally before deploying them to an organization.